**Matching `.TXT` and `.txt` in one reference load**

Four tab-delimited files with mixed-case extensions, two `.TXT` and two `.txt`, make up one reference table in the anthropics/healthcare fraud-detection skill. A glob accepting either case picks up all of them, and the options drop a banner header of 6 rows:

```
glob:"*.[tT][xX][tT]"
opts:{skip:6, delim:'\t', columns:{…}}
```

So that no part is missing, the skill waits for f4, the fourth file, before it ingests. The resulting table is `ptp`.